**`eager_input_streaming`**

`eager_input_streaming` is the tool-definition field that enables fine-grained tool calling in the Claude API. It is set to `True` on the tool itself. In this Python example, `save_article_schema` is the tool's definition and `run_conversation` is an application helper that sends the messages and tools:

```python
run_conversation(
    messages, 
    tools=[{**save_article_schema, "eager_input_streaming": True}]
)
```

The setting turns off API-side JSON validation of the streamed arguments, so chunks arrive without buffering and the application must cope with invalid JSON.